Steve Klementowski, VP of AI at Cyera, described the company's next priorities once access to Claude had been solved. "Learning these tools requires time in them, so we have to invest in enablement," he said in Anthropic's Cyera case study. He added that Cyera was now focusing on the most strategic projects it could take on and on how it could help level up its teams.